**Formatting picture data for an Agent SDK tool response**

Base64 text that begins with `data:image/...;base64,` is the wrong format for a Claude Agent SDK custom tool result, which takes only the raw encoded bytes. The picture's format must be stated too, with a value such as `image/gif`, `image/webp`, `image/jpeg`, or `image/png`. The bytes go in `data`, the format goes in the mandatory `mimeType`, and `type: "image"` identifies the whole object as an image block, in Python as well as TypeScript.